**Fork fails on my Claude Code Remote Control session. Why?**

Forking at claude.ai/code starts a new session from an existing conversation and needs Claude Code v2.1.277 or later on your machine, but some sessions can't be forked. Check these cases:

- **Server launched with `--spawn session`:** a `claude remote-control` server in this mode has capacity for just its single session, so a fork has nowhere to run.
- **Session hosted by an Agent SDK app:** Claude Code refuses to fork a session hosted by the VS Code extension or by any other app built on the Agent SDK.
- **Busy session:** Claude Code may decline while the session is working. Wait until it goes idle, then fork again.

These three are examples, so forking can fail in other sessions too.